Standard Filters, a section of the data-context-extractor skill's template in Anthropic's data plugin (anthropics/knowledge-work-plugins), holds SQL conditions that the generated skill always applies unless explicitly told otherwise. They exclude test and internal data, then invalid or fraudulent records. A "When to override" list follows, naming scenarios in which normally excluded data is included.

```sql
-- Exclude test/internal data
WHERE [TEST_FLAG_COLUMN] = FALSE
  AND [INTERNAL_FLAG_COLUMN] = FALSE

-- Exclude invalid/fraud
  AND [STATUS_COLUMN] != '[EXCLUDED_STATUS]'

-- [OTHER STANDARD EXCLUSIONS]
```